PR Steward is an agent that works on a team's open GitHub pull requests in cloud sessions. For a session in an Anthropic-hosted environment, PR Steward takes its instruction files from the repository's default branch. The default branch is therefore the place to look when checking which instruction files PR Steward reads for a given repository.